An operations engineer sends two SQL commands to Snowflake in one HTTP call, then fetches the handle he got back and finds status information but no rows.

He fetched the parent. In the Snowflake SQL API v2, as described in the snowflake-api skill's reference in Anthropic's claude-tag-plugins repository, a request with several `;`-separated statements needs the session parameter `MULTI_STATEMENT_COUNT` set to the number of statements, or `"0"` for any number; the default is `"1"`. The `200` or `202` response then carries a parent `statementHandle` and a `statementHandles[]` array of child handles:

```json
{
  "statementHandle": "01b2...",
  "statementHandles": ["01b2-child1", "01b2-child2"]
}
```

A `GET` on the parent returns per-child status but no data. To read results, he polls and fetches each child separately with `GET /api/v2/statements/{handle}`.